To catch failures caused by turning thinking off, a Claude API client should look for status 400 and the error type `invalid_request_error`. It should not infer the request's thinking type from the wording. A Claude Sonnet 5.5 request that sent `"between_tools"` and a Claude Opus 5 request that sent `"disabled"` are described in the same terms in these messages. The shared phrase for either state is "thinking is disabled."